The Cloud Recording API is how Zoom meeting transcripts are accessed, using `GET /v2/meetings/{meetingId}/recordings`. In the Zoom plugin's AI Companion Integration example, the response's `recording_files` are filtered by `file_type`:

```javascript
const transcriptFiles = data.recording_files.filter(
  file => file.file_type === 'TRANSCRIPT' || 
          file.file_type === 'CC' ||
          file.file_type === 'SUMMARY'
);
```

Each matching file's `download_url` is then fetched with the bearer token. Files whose `file_extension` is `VTT` are read as text, and `JSON` files are parsed as JSON.